`tool_search_tool_regex_20251119`, the regex variant of the Claude API's tool search tool, checks a pattern against four fields: tool name, description, argument names and argument descriptions. An expected tool goes undiscovered when the pattern matches none of them. Letter case can be ruled out, since matching is case-insensitive. After reviewing the four fields, try the pattern locally in Python:

```python
import re; re.search(r"your_pattern", "tool_name", re.IGNORECASE)
```